**My manager wants to cite Anthropic's benchmark charts as proof that a cheaper Claude model will hold our quality bar. Is that fair?**

It overstates what the charts can show. Anthropic presents the comparisons in its "Optimizing for cost and intelligence" guide as guidance, and it asks developers to confirm them on their own tasks. The reason is that many of the benchmarks are public, so Claude models might have seen those tasks during training, which can raise scores and change costs. Use the charts to shortlist a model and an effort level, then run that shortlist on a sample of your real workload. The result from your own tasks is the evidence to bring to your manager.